Under systemd, the delay before a restart doesn't grow by default: a runner that drained normally and one that failed seconds after launch both wait the same time. Operators of a Claude Code self-hosted environment (public beta for Team and Enterprise plans) who run the runner as a unit with `Restart=always` should therefore set an alert on the unit's restart count and pick one delay that is acceptable after either kind of exit. The setting that holds this delay is `RestartSec`.